**`--profile` and proxy settings in the `ant` CLI**

`--profile` selects the named profile for a command in `ant`, the Claude API's command-line tool. With this flag, requests ignore `ANTHROPIC_BASE_URL`, and they ignore any `Authorization` or `X-Api-Key` line in `ANTHROPIC_CUSTOM_HEADERS` (the variable for extra headers), unless you pipe a key or token to the command. To route a profile's requests through a proxy or gateway, name it with `--base-url` or with the profile's `base_url`.